An admin page for a podcast show-notes generator has a "Refresh" button. Pressing it should display what the agent has done so far, and keeping a live connection open for an occasional glance seems excessive.

Claude Managed Agents sessions can be polled as an alternative to streaming. In the Java SDK, `client.beta().sessions().events().list(session.id())` lists a session's events, and `autoPager()` makes them iterable in a plain `for` loop. Every event reports its kind through `event.type()`.

```java
for (var event : client.beta().sessions().events().list(session.id()).autoPager()) {
    System.out.println(event.type() + ": " + event);
}
```

The button's handler runs this loop on each press. A view that needs events as they happen would use `client.beta().sessions().events().streamStreaming(session.id())`, and the same listing call supplies the history when such a stream reconnects mid-session.